**Status digests and stalled sign-offs in a Slack project channel**

When approvals sit unanswered and a project channel needs a regular status update, Claude can take on both chores in Slack. It follows up where a sign-off has stalled and posts standing digests of project status. A PM, a lead or whoever runs the channel can use it without any linked tools, and an issue tracker can be added as an option. In Claude Tag (Claude in Slack), the use case is "Track projects and chase approvals".